**Q: I'm building an allowlist in config so we only enable fallback credit where it's supported. Exact model IDs?**

Ten Claude models are listed as supporting fallback credit, the Messages API beta that lowers the cost of retrying a refused request on another model:

- **Fable:** `claude-fable-5-2`, `claude-fable-5-1`, `claude-fable-5`
- **Mythos:** `claude-mythos-5-2`, `claude-mythos-5-1`
- **Opus:** `claude-opus-5-6`, `claude-opus-5-5`, `claude-opus-5`
- **Sonnet:** `claude-sonnet-5-6`, `claude-sonnet-5-5`

Being on a listed model is not the only requirement. Both the first request and the retry need the `fallback-credit-2026-07-01` beta, and the retry must go to a permitted fallback model within 5 minutes. Some refusals return no token at all, so keep a code path for that case.